**Reading the numbers: a Claude API message thread result that needs one more column**

A report on message threads (which let calls after a conversation's first upload only new messages to the Claude API) often arrives as two TTFT figures, one with the thread and one without. TTFT is time to first token. Two figures alone can't be interpreted, and the reason is the failure path.

If a continue, meaning a follow-up call on the thread, can't go on, the entire conversation is uploaded again, which is slower than running with no thread. An SDK helper may resend or abandon the thread with no error reaching the application. A disappointing figure may thus describe a thread that kept breaking.

The missing column is the number of large requests after the first call. With per-call request bytes logged, it is a short computation in Python:

```python
def large_after_first(bytes_per_call, threshold):
    return sum(1 for size in bytes_per_call[1:] if size > threshold)
```

Choose `threshold` from your own traffic, and print the count next to every timing.

Three further questions decide whether the seconds are valid:

- Did the clock start before the request was sent, and did traffic cross production's uplink? Otherwise the timing omits the upload that the thread removes.
- Is TTFT taken over calls after the first, with failed continues and retries counted in?
- Are request bytes per call shown alongside? They fluctuate far less than seconds.